**A chat assistant whose traces never finish**

A language-tutoring app streams Claude's replies, and learners often tap "stop" halfway through an answer. The developer has OpenTelemetry tracing set up with the Anthropic SDK, yet the trace records for these interrupted replies never finish.

The cause is the lifetime of a streaming span. A span is the record that the Anthropic SDK emits for each request it sends, and for a streamed message it is named `anthropic.messages.create`. That span ends in one of two ways: the application code reads the stream all the way through, or the code closes the stream. Breaking out of the read loop does neither, so the span stays open.

The fix belongs in the handler for the stop button. Whenever the app quits reading a stream before the end, it should close that stream, and the `anthropic.messages.create` span then ends.